# Environment variable reference for Claude in Amazon Bedrock

Claude in Amazon Bedrock serves the Messages API on the `bedrock-mantle` endpoint. The Anthropic SDK clients can take their region and credentials from the environment.

| Variable | Role | Gives way to |
| --- | --- | --- |
| `AWS_REGION` | Alternative to passing a region to the client | n/a |
| `AWS_DEFAULT_REGION` | Tried by every SDK except Java | A passed region or `AWS_REGION` |
| `AWS_BEARER_TOKEN_BEDROCK` | Bearer token (Amazon Bedrock API key) | Credentials passed at client creation |
| `AWS_ACCESS_KEY_ID`, `AWS_SECRET_ACCESS_KEY`, `AWS_SESSION_TOKEN` | Part of the client's AWS credential chain | Passed credentials, then the bearer token |

To set the region in code, use the name that the language expects. Python takes `aws_region`, TypeScript takes `awsRegion`, C# takes `AwsRegion`, and Go takes the `AWSRegion` field of `bedrock.MantleClientConfig`.

Java is the exception. It looks at the environment only when the program calls `BedrockMantleBackend.fromEnv()`. That method follows the default AWS Region provider chain, which also checks the AWS config file and EC2 instance metadata.

A cURL request references the three key variables directly and writes the region into both the host name and the signing option:

```bash
curl https://bedrock-mantle.us-east-1.api.aws/anthropic/v1/messages \
  --aws-sigv4 "aws:amz:us-east-1:bedrock-mantle" \
  -u "$AWS_ACCESS_KEY_ID:$AWS_SECRET_ACCESS_KEY" \
  -H "x-amz-security-token: $AWS_SESSION_TOKEN" \
  -H "content-type: application/json" \
  -H "anthropic-version: 2026-10-21" \
  -d '{"model": "anthropic.claude-opus-5-5", "max_tokens": 1024, "messages": [{"role": "user", "content": "Hello, Claude"}]}'
```